`ant profile set <key> <value> --profile <name>` is the form for editing a profile, meaning a named sign-in record, in the Claude Platform `ant` CLI. The key comes first, its new value follows, and `--profile` names the record to change.

```bash
ant profile set workspace_id wrkspc_01... --profile other-ws
```

When the key is `workspace_id`, as here, credentials that were already issued are unaffected. Run `ant auth login` under `other-ws` to get a token for the new workspace.